**Checking which Slack workspaces are set up for Claude Tag**

An organization can see all of its set-up Slack workspaces, latest `created_at` first, or check a single one by Slack's identifier for it. The single lookup uses `slack_workspace_id`, and an empty `data` means that workspace is not set up. One case differs: a workspace in a connected Slack Enterprise Grid gives 404 until its setup is done. The beta Claude Tag API provides this through List Slack Workspaces:

```
GET /v1/organizations/claude_tag/slack_workspaces
```